**Timeline of an Assisted Loan Application with Zoom Cobrowse**

This timeline arranges recommendations from the Form Completion Assistant use case in the partner-built Zoom plugin (anthropics/knowledge-work-plugins) in the order they arise during one session. The use case relies on the Zoom Cobrowse SDK for co-browsing, where a support agent watches and guides a customer's form in real time.

**Before help is needed.** The loan application already carries help buttons in the recommended places: an always-visible one at the top of the form, one at the beginning of each complex section, and others near confusing field labels.

**When the customer asks for help.** The "Privacy First" practice says to get consent before starting the session.

**While the agent is connected.** Under the same practice, fields are masked (hidden from the agent) by default, and unmasking happens only if absolutely necessary. Clear indicators show when a field is masked. The sample form prints "This field is hidden from support agents" under its SSN and date of birth inputs.

**If the page is refreshed.** A customer refreshing the page during assistance is one of the listed challenges, and the recommended solution is to implement auto-reconnection.

**When the session is recorded.** The use case shows how to log the assistance to Salesforce by updating a lead:

```javascript
async function logFormAssistance(leadId, sessionData) {
  await salesforce.leads.update(leadId, {
    Form_Assistance_Date__c: new Date(),
    Assistance_Duration__c: sessionData.duration,
    Form_Completed__c: sessionData.completed,
    Agent_Id__c: sessionData.agentId
  });
}
```

The four custom fields hold the date of assistance, its duration, whether the form was completed and the ID of the agent who helped.